Two teams at a manufacturing-equipment maker generate long maintenance manuals with Claude: one in a Go backend and one in a C# desktop tool. Both have raised `max_tokens` to large values and want a whole reply, with no dropped connection and no fragment-joining code of their own.

The Anthropic SDK requires streaming for large `max_tokens` values to avoid HTTP timeouts, and each language pairs a Messages API streaming call with an accumulation helper:

- Go: `.NewStreaming()` opens the stream, and `message.Accumulate()` gathers the events. The result is the same `Message` that `client.Messages.New()` returns.
- C#: `.CreateStreaming()` opens the stream, and `.Aggregate()` gathers the events. The result is the same `Message` that `client.Messages.Create()` returns.

The streaming call keeps the HTTP connection alive with server-sent events, and each team's formatting code goes on reading an ordinary `Message`.